**`deleted_with_profile` on cascaded destination and rule deletions**

`deleted_with_profile` is set on the `ccr_agent_proxy_destination_deleted` and `ccr_agent_proxy_rule_deleted` activities that the Claude Compliance API (`GET /v1/compliance/activities`) records when a whole Claude Code agent proxy profile is deleted. A profile is a named, reusable bundle of access policy. Every destination removed together with it emits its own destination activity, and every rule removed together with it emits its own rule activity. Each kind is limited to 100 activities per profile deletion, so a profile holding more than 100 rules yields no more than 100 rule activities.